A Splunk administrator has spent an afternoon searching for a ready-made package that imports Claude's administrative logs. The search can stop, because the Claude for Government Compliance API has no separate Splunk add-on. The reference implementation for a Splunk HTTP Event Collector job is a scheduled polling worker.

The worker calls `/gateway-api/v1/compliance/activities` on a fixed interval with `since=<watermark>`, where the watermark is the saved time from the previous run. It forwards each event to the collector's HTTP endpoint and follows `after_id=<last_id>` until `has_more` is false. It then moves the watermark to one hour before the newest `created_at` it saw, and it deduplicates on each event's `id`. The job must stay within 30 days of the present, since a longer gap cannot be recovered.